Get Token Usage By Dimension and Get Cost By Dimension are Claude API analytics endpoints that each cover a date range. The first returns token usage broken out by dimension. The second returns cost in USD, likewise broken out by dimension. Both are GET requests, listed here in that order.

```
GET /v1/organizations/analytics/usage
GET /v1/organizations/analytics/cost
```